**`_mode_announced` resets when `MODE_EXIT` is delivered**

`_mode_announced` records whether the full mode text has been sent by `ModeAgent`, the agent in Anthropic's Python orchestration mode example for the Claude API. Delivering `MODE_EXIT` flips it back to `False`. Any later re-enable of subagent fan-out is then handled as a fresh entry: the complete `MODE_ENTER` text is sent in place of the one-line `MODE_REFRESH`, and `_turns_since_reminder` returns to 0. All three notices are mid-conversation system messages, which depend on model and platform support.

```python
if self._exit_pending:
    self._exit_pending = False
    self._mode_announced = False
    due.append({"role": "system", "content": MODE_EXIT})
```